**I'm mid-refactor on my own branch and want Claude Code to remember some architecture decisions. How do I do that without changing things for my teammates?**

Use the local CLAUDE.md. It is one of the four locations where Claude Code's CLAUDE.md instructions can live, it is ignored by git, and it holds your personal notes for that one repository only.

Your case is exactly what it suits. Architectural decisions for a refactor on your branch don't belong in the project CLAUDE.md, because that file is checked into the repo and would affect your whole team. The user CLAUDE.md follows you across every project on your machine, which is broader than you need. Claude loads the local file at launch along with the others, so your notes are in play for this repo and stay yours.